# Briefing: the Quality Checklist in data-context-extractor

**Subject.** The data-context-extractor skill belongs to the data plugin in Anthropic's anthropics/knowledge-work-plugins repository. It questions analysts about their warehouse and generates a company-specific data analysis skill made of a SKILL.md file and a set of reference files. Its Quality Checklist has seven items that Claude is told to verify before delivering a generated skill. They are grouped by theme below.

**Structure of SKILL.md.** Claude confirms that the frontmatter is complete, with both a name and a description. It also confirms that the navigation section of SKILL.md links to the reference files.

**Business meaning.** Three items cover what the data means:

- The entity disambiguation section is clear. Entity disambiguation settles what people at the company mean by words such as "user" or "customer".
- Key terminology is defined.
- Standard filters and exclusions are documented.

**SQL content.** Every domain needs at least 2-3 sample queries. The SQL has to use correct dialect syntax, the dialect being the variety of SQL that the company's warehouse uses. The skill names BigQuery, Snowflake, PostgreSQL/Redshift and Databricks as common warehouse options.

**Link to the table standard.** The figure of 2-3 appears a second time in the skill's Reference File Standards. In table documentation, the Sample Queries field covers 2-3 common query patterns. The wording differs in unit and strength: the checklist counts per domain and says "at least", whereas the table standard describes a field of a table's documentation. That same standard also fixes the layout of the Key Columns field, which is a table giving each column's name, type, description and notes.